**How to swap in your own `OkHttpClient` under the Anthropic Java SDK**

Before starting, check whether the SDK's available network options already solve the problem. Replacing the default client is the step to take after those have been tried.

**1. Learn what the current dependency brings in.** A standard Gradle build declares:

```kotlin
implementation("com.anthropic:anthropic-java:3.27.0")
```

That artifact is one of three that make up the SDK.

| Artifact | OkHttp | Exposes |
|---|---|---|
| `anthropic-java-core` | No dependency on it | `AnthropicClient`, `AnthropicClientAsync` and their implementation classes |
| `anthropic-java-client-okhttp` | Depends on it | `AnthropicOkHttpClient`, `AnthropicOkHttpClientAsync` |
| `anthropic-java` | Depends on both artifacts above | The APIs of both |

`anthropic-java` contains no logic of its own. The core SDK logic lives in `anthropic-java-core`, and the client types there can work with any HTTP client. The split lets a project replace the default HTTP client without pulling in unnecessary dependencies.

**2. Change the dependency.** Remove `anthropic-java` from the build and declare `anthropic-java-core` in its place.

**3. Copy the class.** Take the `OkHttpClient` class from `anthropic-java-client-okhttp`, add it to your own source tree, and make your customizations in that copy.

**4. Build the Claude API client differently.** `AnthropicOkHttpClient` belongs to `anthropic-java-client-okhttp`, so code that depends only on `anthropic-java-core` constructs an implementation class instead. Use `AnthropicClientImpl` for synchronous calls or `AnthropicClientAsyncImpl` for asynchronous calls, constructed with the customized client from step 3.